The roadmap-update skill in Anthropic's product-management plugin gives five steps for communicating a roadmap change. First, acknowledge the change, being direct about what is changing and why. Second, explain the reason, meaning the new information that drove the decision. Third, show the tradeoff: what was deprioritized to make room, or what is slipping. Fourth, show the new plan as an updated roadmap. Fifth, acknowledge impact by saying who is affected and how.